**Forced stops, archives, and deletes to repeat after a restore**

Forced stops, archives, and deletes made after the backup are undone by a database restore on a self-hosted Claude Managed Agents server, and you repeat them once the agents are paused again. Repeat each forced stop. Redo your other later changes, such as revoking keys. Archive each session that ended after the backup, and delete again each session that you had deleted.